During a demo, a manager at a logistics company asks Hana how her document assistant decides that one passage is "closest" to a question. Hana knows the stored passages and the question are all lists of numbers, but she cannot name the comparison.

The measure is cosine similarity. In the retrieval-augmented generation (RAG) pipeline taught in Claude Academy's "Building with the Claude API" course, each text chunk and the user's query become embeddings, vectors of numbers. The vector database uses cosine similarity, the cosine of the angle between two vectors, to determine which stored embeddings are most similar to the query embedding. The course pictures this on a unit circle, where the query's arrow nearly overlaps the arrow of the best-matching chunk and sits far from the other. Hana can explain that the chunk pointing in nearly the same direction as the question is the one placed in the prompt for Claude.